**Got a 409 "busy" error while updating our Claude org's IP allowlist. Did half my ranges get written?**

No, nothing was saved. The Replace IP Allowlist endpoint in the Claude API's beta organization API, `POST /v1/organizations/ip_allowlist`, returns HTTP status 409 with `error_code: "ip_allowlist_busy"` when other changes to the organization were in progress as your request came in. Your write was not applied, so there is no partial update to undo. The remedy is to send the same request again. Check the `error_code` before you retry, though, because this endpoint also uses status 409 for a different error, `ip_allowlist_version_mismatch`, which calls for reading the list again.